**Q: I'm making a little dashboard of events booked through Zoom Scheduler. It shows the events and who's attending, and maybe lets staff change or delete one. What should I ask for in OAuth?**

The scheduled events group in Zoom Scheduler covers these tasks with five granular OAuth scopes, per the Zoom plugin's reference in Anthropic's knowledge-work-plugins repository. For reading, "List scheduled events" uses `scheduler:read:list_scheduled_events`, "Get scheduled events" uses `scheduler:read:scheduled_event`, and "Get scheduled event attendee" uses `scheduler:read:scheduled_event_attendee`. For changes, "Patch scheduled events" uses `scheduler:update:scheduled_event` and "Delete scheduled events" uses `scheduler:delete:scheduled_event`. Each one also exists with an `:admin` suffix, such as `scheduler:read:scheduled_event_attendee:admin`. The list scope ends in the plural `events`, while the get, patch and delete scopes use the singular `scheduled_event`.